Auditing an eval up front is a small time investment with a large typical return. In evaluation work on the Claude API, the most surprising results usually turn out to be bugs in the eval and not facts about the model being tested. An hour spent auditing at the start routinely saves days that would otherwise go to chasing phantom differences, meaning score gaps that come from the eval's own defects.